**Q: Months ago I pushed an `allow` for a mail-sending tool of the built-in Microsoft 365 connector in Claude Desktop. Will users still be asked before Claude sends?**

In Chat and Cowork, they may not be. Claude Desktop v18.57950.1 (2026-12-08) changed `toolPolicy` for the built-in Microsoft 365 connector in third-party (3P) deployments. An `allow` that names a tool that sends mail, changes events or posts in Teams counts if device management or the Admin Console set it. Chat and Cowork on people's computers then don't ask, even if the `allow` was set earlier.

Your older entry therefore counts if it came from one of those two places. To keep approval for that tool, use `ask`.